`/memory` in Claude Code lost one ability in certain sessions with version 2.1.285 (September 29, 2026). From a background session, or from a session that one of Claude Code's own tools started, it can no longer turn Auto-memory on. Turning Auto-memory off from those sessions continues to work.